A community manager runs a busy Slack workspace and is about to add Claude to a channel of 300 people. She wonders whether it will announce itself, how it fixes its own mistakes, and whether it can tidy up documents it made.

The Claude Code 2.1.299 changelog lists three Claude Tag changes to Claude in Slack that answer her. Claude joins channels with more than 100 members quietly, with no intro message, so her channel will see no greeting.

When it gets a message wrong, it edits the message in place and adds a short "Edited" note instead of striking through the old text. Readers should look for that note.

It can also delete a canvas that it created in a channel when someone asks it to. The ability covers canvases Claude created, and the manager triggers it by asking.